Viktor's team at an energy company uses Claude Platform on AWS. He found a colleague's one-liner for checking the organization's caps, but it sends a bearer API key to `api.anthropic.com`, and what he holds are AWS credentials.

List Organization Rate Limits, from the beta organization API, has its own request form on Claude Platform on AWS. The host is regional, and the request is signed with SigV4, AWS's request-signing scheme, through curl's `--aws-sigv4` option:

```bash
curl https://aws-external-anthropic.$AWS_REGION.api.aws/v1/organizations/rate_limits \
    -H 'anthropic-version: 2026-10-21' \
    --aws-sigv4 "aws:amz:$AWS_REGION:aws-external-anthropic" \
    --user "$AWS_ACCESS_KEY_ID:$AWS_SECRET_ACCESS_KEY" \
    -H "x-amz-security-token: $AWS_SESSION_TOKEN" \
    -H "anthropic-workspace-id: $ANTHROPIC_AWS_WORKSPACE_ID"
```

The region appears twice, in the hostname and in the signing string. Viktor's access key pair goes in `--user`, his session token in `x-amz-security-token`, and his workspace ID in `anthropic-workspace-id`. The path stays `/v1/organizations/rate_limits`.